**Where do I even start with a CLAUDE.md file? Blank page, no idea what goes in first.**

Begin with basic project structure and build documentation. That is the starting point recommended in Anthropic's November 25, 2025 guide to CLAUDE.md, the configuration file that Claude Code automatically incorporates into every conversation. From there, the guide says to expand the file based on actual friction points in your workflow. Anthropic describes the purpose this way: CLAUDE.md files "turn Claude Code from a general-purpose assistant into a tool configured specifically for your codebase."